**Go developer here. The Python snippets read `dream.usage`; what's my equivalent, and is it an estimate?**

In Go, and also in C#, the field is capitalized: `Usage`. It lives on the dream resource in Claude Managed Agents (dreams are the research preview job that reorganizes a memory store), and it reports the exact token totals, which are billed at the selected model's standard API rates.

For comparison, the Python SDK reads it like this:

```python
dream = client.beta.dreams.retrieve(dream.id)
print(dream.usage.input_tokens)
```

Timing affects what you see. While the dream is `running`, the numbers update as work progresses. After a cancellation they might keep changing for a few seconds as in-flight work winds down, so poll until `Usage` stabilizes if you need the final count.